For a week, a support team's agent received new-ticket callbacks from an MCP server, and then they stopped. Nothing had been redeployed. The developer, Ines, had registered the callback URL once at setup and never touched it again.

A likely cause is an expired subscription. Webhook subscriptions in the MCP Events extension (SEP-3415, created 2026-10-05, for protocol revision `2026-07-28` and later) have a TTL, a lifetime negotiated at subscribe time. The client suggests one and the server grants one, which may be no expiry at all.

Unless the grant was no expiry, the client refreshes by calling `events/subscribe` again before the TTL runs out. When refreshes stop, the subscription expires and the server reclaims its resources. Ines should schedule refreshes according to the lifetime the server granted, not the one she suggested.